The anthropic-sdk-rust `CLAUDE.md` tells contributors: "Rarely silence a checker." Its reasoning is that a suppression usually means the code is doing something wrong, so the code or its types should be fixed first. A suppression that stays has to name its rule and have an obvious reason. The file's design rules also say "Type safety comes first." Going around the type system is occasionally necessary, but it is usually a sign that something should be restructured.